**Q: Is Claude Cowork basically just a chat window where I paste stuff in and copy answers out?**

No. Claude Cowork is built for handing off complete tasks to Claude, and Claude does the work directly in the places where your material already lives. It works with three things: files on your computer, the tools you have connected to it, and your browser. So instead of pasting a document into a conversation and carrying the reply back yourself, you delegate the whole job and Claude acts on those files, tools and browser pages. Before it makes changes on your machine, you can review the plan Claude has drawn up for the task.